A backend developer at a logistics company wants help adding a shipment-tracking feature, but she worries that an AI assistant will start editing files before she has agreed to a plan. Anthropic's Feature Development Plugin (feature-dev, in the claude-plugins-official repository) addresses this in its `/feature-dev` command, a guided workflow of seven phases. Phase 5, Implementation, is where the feature gets built, and it waits for her explicit approval before starting. The plugin's README states the rule directly: "Implementation only starts after you approve." By that point she has answered clarifying questions in Phase 3 and been asked in Phase 4 which architecture approach she prefers. She starts the workflow with a command such as `/feature-dev Add caching`, works through the earlier phases, and gives her approval when she is ready for building to begin.